**My understanding is that once a marketplace is listed in `extraKnownMarketplaces`, Claude Code installs its plugins for everybody. Right?**

Not quite. `extraKnownMarketplaces` tells Claude Code to register a plugin marketplace, and registration alone doesn't settle whether any of its plugins get installed. Plugins are switched on or off through a different setting, `enabledPlugins`, keyed by `plugin-name@marketplace-name`.

Even for a plugin that `enabledPlugins` names from that marketplace, installation depends on two things: the plugin's source, and which settings file enables it. Enabling a plugin in project settings, for example, turns it on for everyone in the repository but doesn't install it, so each user installs it. A marketplace plugin with no `enabledPlugins` entry at any scope stays off.